**At what point should I stop sending Claude every tool up front?**

*Our agent on the Claude API started small, but we keep bolting on integrations and the tool list is getting long. Is there a rule of thumb for when to change approach?*

Yes. The feature to look at is the tool search tool, which lets Claude search your catalog and load only the tools a request needs. Use it when any one of these is true:

- You have 10 or more tools available.
- Your tool definitions take up more than 10k tokens.
- Tool selection accuracy falls as you add tools.
- You aggregate multiple MCP servers (200+ tools).
- Your tool library grows over time.

A single match is enough. Since you keep adding integrations, the last condition already describes your agent.